**I got a banner about my employer's Claude Enterprise domain claim. If I ignore it, my personal account just carries on as before, right?**

It won't. A domain claim moves personal Free, Pro, and Max accounts on a verified company domain into the Enterprise workspace, and at the 30-day deadline any personal account that hasn't been migrated is deactivated.

If you don't choose a migration option by then, you are given a fresh Enterprise account by default and your data is emailed to you, but your personal account is no longer accessible. Signing in to the Enterprise workspace also requires being in your organization's identity provider. Once all accounts are migrated or deactivated, no personal accounts exist on the domain.